Sprinklers at a golf course are scheduled by a Go assistant that lets Claude call a watering function. The function's author declared zone and duration as expected inputs and then used whatever arrived, trusting that something upstream had already compared it with that declaration.

That trust is a pitfall when using `EagerInputStreaming` with the streaming tool runner in the Claude API Go SDK, a beta feature created with `client.Beta.Messages.NewToolRunnerStreaming`. The runner builds each message and runs its tool calls, but it doesn't validate a tool's input against the tool's `InputSchema()`. Checking the input is the job of the handler, the code that executes the tool.

The setting is applied through a `BetaToolParam` in `params.Tools` that has the `EagerInputStreaming` field plus the tool's `Name()`, `Description()` and `InputSchema()`. Repeating the schema there doesn't make the runner validate. The watering handler should confirm that zone and duration are present and usable before opening any valve.